# How to authenticate to Foundry with Microsoft Entra in the Anthropic Python SDK

`AnthropicFoundry`, the Foundry client in the Anthropic Python SDK, can authenticate with Azure AD (Microsoft Entra) in place of an API key. This option exists for enhanced security. It relies on a token provider, an object built with helpers from `azure.identity` and handed to the client when the client is created.

1. Import `DefaultAzureCredential` and `get_bearer_token_provider` from `azure.identity`.
2. Create a credential by calling `DefaultAzureCredential()`.
3. Pass that credential and the string `"https://ai.azure.com/.default"` to `get_bearer_token_provider`. The return value is the token provider.
4. Construct `AnthropicFoundry` with the provider as `azure_ad_token_provider`. Leave out `api_key`, but keep `resource`, which names your Foundry resource.
5. Send a message, then loop over `message.content` and print `block.text` for every block whose `type` is `"text"`.

```python
from anthropic import AnthropicFoundry
from azure.identity import DefaultAzureCredential
from azure.identity import get_bearer_token_provider

credential = DefaultAzureCredential()
token_provider = get_bearer_token_provider(
    credential,
    "https://ai.azure.com/.default"
)

client = AnthropicFoundry(
    azure_ad_token_provider=token_provider,
    resource="my-resource",
)

message = client.messages.create(
    model="claude-sonnet-5-6",
    max_tokens=1024,
    messages=[{"role": "user", "content": "Hello!"}],
)

for block in message.content:
    if block.type == "text":
        print(block.text)
```

Substitute the name of your own Foundry resource for `"my-resource"` before running the script. Only the construction of the client differs from API-key authentication. The `client.messages.create` call to `claude-sonnet-5-6` and the loop that prints the text blocks are written identically under both methods.